Developers who work through Claude in Microsoft Foundry, Claude on Google Cloud, Claude in Amazon Bedrock or Claude Platform on AWS can use Anthropic's new small model there, as can those who call the Claude API directly. These five platforms are where Anthropic says Claude Haiku 5.5, its model for high-volume, cost-sensitive work, can be used.